Chloe writes weekly adoption reports for an engineering director. Her C# job has two clumsy steps: a hand-kept lookup table that says which plugin each skill came with, and a loop over every workspace to find those belonging to a few customers.

Version 13.18.0 of the Anthropic C# SDK, released on 2026-12-07, gave her replacements. It added `plugin_id` to organization skills analytics, so the plugin's ID comes with the analytics data. It also added a `user_profile_ids` filter to the list workspaces method, which lets her pass user profile IDs and narrow the list in the request.

A third addition in that release concerns error handling: the `storage_capacity_reached` error code on workspaces. Chloe's job can recognize that code by name when a workspace call fails. All three need 13.18.0 or later.